**We've always tracked callers by `Mcp-Session-Id`. Once a session exists, can we treat that ID as the user's identity?**

No. Model Context Protocol (MCP) revision 2026-07-28 has no sessions at all. If your server supports only that revision, it should ignore the `Mcp-Session-Id` header.

If your server also accepts clients on older protocol revisions, it must never use a session ID as proof of who the caller is. A protected MCP server is an OAuth resource server, and what it validates is the access token that the authorization server issued for it. The risk with session IDs is covered under Session Hijacking in the MCP documentation for the 2025-11-25 revision.